**Diagnosing problems in the Claude Skills Cookbook notebooks**

The Claude Skills Cookbook, part of the anthropics/claude-cookbooks repository, pairs several symptoms with fixes. The guide below is arranged by what appears on screen.

**If you see `ValueError: ANTHROPIC_API_KEY not found`,** check the environment file. Copy `.env.example` to `.env` and add your key there.

**If you see `Error: Skills feature requires beta header`,** make sure the client sends the correct beta headers, as the notebooks show. The cookbook's configuration sets them like this:

```python
client = Anthropic(
    api_key="your-api-key",
    default_headers={
        "anthropic-beta": "code-execution-2025-08-25,files-api-2025-04-14,skills-2025-10-02"
    }
)
```

**If you see `Error: Request exceeds token limit`,** there are two recommended responses. You can split the large operation into smaller chunks, or you can use progressive disclosure, the design under which Skills load in stages to keep token usage down.

**If your download or metadata code uses `.content` or `size`,** change the names. In the Python SDK, the cookbook says to get downloaded bytes with `.read()` rather than `.content`, and to get a file's size from `size_bytes` rather than `size`:

```python
f.write(content.read())
print(f"Filename: {info.filename}, Size: {info.size_bytes} bytes")
```

**If the output shows `[overwritten]`,** a rerun cell has replaced a file that already existed. That is the default behavior. All of the notebooks include helper functions for file download, and existing files are overwritten when cells run again.